Encryption of the `secrets.json` file in MCP Inspector v2 changes the condition for exposure from "the file leaked" to "the file and the key leaked". If the key sits beside the secrets file, in the same backup, volume or repository, it buys nothing. It is also no defense against someone who already has root, or the Inspector's own user, on the machine or in the container. Where that is unacceptable, use an OS keychain or the memory store.